**The host serving my MCP App in Claude seems to change with every conversation. How do I pin it?**

That host is the sandbox host, a subdomain of `claudemcpcontent.com` that serves your MCP App's view (one rendered instance of the app's UI). It varies between conversations when `ui.domain` isn't set. On your server, set `ui.domain` on the view's `ui://` resource.

Place `domain` under `_meta.ui` together with `csp` and `permissions`, on the content item that your `resources/read` handler returns. If `_meta.ui` is set on the content item, Claude ignores `_meta.ui` on the `resources/list` entry. This matters when you embed a website that restricts framing, because its `frame-ancestors` directive has to name the sandbox host.